`GetErrorCode()` on `IMeetingAICompanionQueryItem` returns a `MeetingAICompanionQueryRequestError` for an AI Query answer in the Zoom Meeting SDK for Windows. The Zoom plugin's AI Companion example in anthropics/knowledge-work-plugins displays the answer to the user only when that value equals `MeetingAICompanionQueryRequestError_OK`. Any other code sends it to the error branch, where it reads the message from `GetErrorMsg()`.

```cpp
MeetingAICompanionQueryRequestError errorCode = pQueryItem->GetErrorCode();
if (errorCode == MeetingAICompanionQueryRequestError_OK) {
    // Display answer to user
} else {
    // Handle error
    const zchar_t* errorMsg = pQueryItem->GetErrorMsg();
}
```